Calls that Claude makes to Google APIs for an architecture practice run under a service account's identity. The office manager would like them to run as the projects lead instead, and the developer asks which setting changes that.

The setting is `subject`, an optional field in the `auth` object of a `gcp_service_account_key` credential. That Claude Tag Bundle credential type has Claude Tag fetch a Google access token for Claude's requests. It is managed with the Claude Tag API, a beta for Claude Enterprise organizations only.

Setting `subject` to a Google Workspace user's email address makes Claude act as that user. Leaving it out keeps Claude acting as the service account, which is what the practice sees now. One prerequisite lies on Google's side: the service account must have domain-wide delegation. A Google Workspace administrator grants that, so the developer has to ask the practice's administrator.